Kenji, a junior developer, pastes an identifier from a colleague's message into his request for a list version and gets a 404 back. He wants to know what the failure tells him.

The error code in the response is `eligibility_list_not_found`, one of the errors for the Claude API's beta Eligibility Lists endpoints. It has HTTP status 404 and means that no version of an eligibility list that the organization can read has this ID. The statement is limited to versions that Kenji's organization can read. Its details object is `BetaEligibilityListNotFoundErrorDetails`, with `error_code` set to `"eligibility_list_not_found"`.

The status alone would not identify the problem, because `eligibility_list_file_retired`, which means a version's file has been retired, is also a 404. Kenji reads `error_code` to tell the two apart.